Meko, a plugin in the Claude marketplace, gives users a place to keep what it calls shared context: agent memory, conversations and knowledge base documents. Storing this context allows it to be shared across agents and harnesses. Meko's listing says users do not have to stitch the pieces together themselves, because Meko has already done that work behind the scenes. It also states that everything works out of the box with natural language and that no knowledge of SQL is required.